**An inbox agent and a research agent**

Consider two agents built on Claude Managed Agents (beta). The first processes emails, tickets or uploads and can run commands with a credential. Text in a message could tell it to use that access, so give it a single-purpose custom tool in place of `bash`, or put `bash` on `always_ask` so each call is approved. The second browses webpages and search results and can also write files or change records. Here the fix is on the reading side: disable `web_fetch` and `web_search`, or restrict them to sites you operate or trust.